**Two automatic settings that part ways after installation**

Yusuf, a systems administrator at a publishing house, tested two settings for a style-guide plugin in Claude Desktop on 3P. Both put the plugin on his test machine without a click, and he couldn't tell why there were two.

The plugin sits in `org-plugins/`, the system-wide folder for organization plugins, and the setting is `installationPreference` in its manifest, `.claude-plugin/plugin.json`. Both `"auto_install"` and `"required"` install the plugin automatically. The difference appears when someone wants it gone:

* With `"auto_install"`, an editor can uninstall the plugin, and it stays uninstalled.
* With `"required"`, **Uninstall** is hidden, and a copy that gets removed reinstalls at the next sync, meaning at launch or when a session starts.

Yusuf's editors must all follow the house style, so he chooses:

```json
"installationPreference": "required"
```

For a plugin that editors may decline, `"auto_install"` is the fit.